A single extra key separates the basic Claude prompt caching marker from one with a 1-hour TTL (time to live). Take a system text block sent to the Claude Messages API that holds a long shared prompt. Its marker starts as `{"type": "ephemeral"}`. Keeping that `type` as it is and adding `"ttl": "1h"` beside it produces the one-hour version of `cache_control`:

```json
"system": [
  {"type": "text", "text": "<large shared prompt...>", "cache_control": {"type": "ephemeral", "ttl": "1h"}}
]
```